**Our provisioning script always sends `{"model": {"id": "claude-opus-5-6"}}` when it updates an agent in Claude Managed Agents. Same model as before, so that's harmless, yes?**

Not if the agent has an `inference_geo` pin, the setting that fixes the geography serving its model requests. When `POST /v1/agents/{id}` supplies a `model` object, every `model` field other than `effort` is replaced along with the object. Sending `model` without `inference_geo` therefore clears the pin, even though the `id` is unchanged. Once unset, each model request follows the workspace's default inference geo.

Repeat the pin whenever you send the object:

```json
{"model": {"id": "claude-opus-5-6", "inference_geo": "us"}}
```

Leaving `model` out of the update entirely also works, since omitted fields are preserved.